**How to prepare a request for the Marketing plugin's email-sequence skill**

Anthropic's Marketing plugin, from the knowledge-work-plugins repository on GitHub, drafts multi-email campaigns through its `email-sequence` skill. The plugin installs with two commands:

```bash
claude plugin marketplace add anthropics/knowledge-work-plugins
claude plugin install marketing@knowledge-work-plugins
```

**Step 1: Start the skill.** Run `/email-sequence`; the argument hint, "[sequence type]", shows what to put after the command. You can instead ask in plain words to create, design, build or draft an email sequence, drip campaign, nurture flow or onboarding series.

**Step 2: Supply the three core inputs.** State the sequence type. State the goal, such as activating new users, converting leads to customers, reducing churn, driving event attendance or upselling to a higher tier. Describe the audience: who receives the emails, what stage they are at, and segmentation details like role, industry, behavior triggers and lifecycle stage. The skill instructs Claude to ask for these before proceeding if you leave them out.

**Step 3: Add optional details.** You may give a number of emails and a cadence preference such as "every 3 days" or "weekly". Without a count, the skill has Claude recommend one from its sequence type templates. Extra context is also optional: offers or discounts, CTAs (calls to action) or landing pages, content assets, product features, and competitor differentiators.

**Step 4: Settle the brand voice.** If a voice is configured in local settings, the skill directs Claude to apply it automatically and tell you so. If none is configured, the skill has Claude ask: "Do you have brand voice guidelines I should follow? If not, I'll use a clear, conversational professional tone."